A password prompt on a website is answered through a separate form that you fill in on your own device when you use the Claude Duet research preview. What you enter there travels directly to the browser, and the design intent is that it stays out of the chat. The same browser is where Claude Duet aims to respect whatever rules a site has set for agents. It is Claude Duet's own browser in the cloud, used for sites that lack a connector.